IP allowlisting, session duration, users, roles and organization settings stay inside each individual Claude organization after a company enrolls in centralized management, which is in beta on Enterprise plans. Parent-level settings, SSO enforcement among them, are neither visible to nor editable by the people who run that single organization. The role with this scope is the child organization admin. The organizations themselves are not combined by enrolling: a hard data boundary separates them, and each retains its users, roles and projects.